"We can query the chat history right now, so let's copy some into the repo," suggests an engineer on a Claude-based ski-rental assistant. The team wants a repeatable check to run before each model change.

That check is an eval: example inputs, a runner that sends them through the Claude app, and a grader for the outputs. Production logs are the highest-fidelity input source, but access today does not make them usable in practice. Before pulling any sample, the engineer asks two questions. Will a retention policy force this data to be deleted? Does it contain PII (personally identifiable information) that can't sit in a repo?

An eval built on data that must be discarded can't be re-run next quarter, which makes it worse than a synthetic eval that can. A yes to either question means fetching inputs by identifier, anonymizing a sample, or rewriting inputs synthetically.